**Thinking budgets on Amazon Bedrock and Azure-hosted Foundry**

*We deploy to Amazon Bedrock (not bedrock-runtime) and to Microsoft Foundry hosted on Azure. Which Claude models let us cap, or at least steer, reasoning tokens there?*

Just Claude Haiku 4.5. On those two offerings, it is the single model with extended thinking through the Messages API, and its status is available. Extended thinking is the mode enabled by `thinking.type: "enabled"` with `budget_tokens`. The value steers more than it caps: it is a target, and only `max_tokens` is a hard limit.

Take care with similar names. Amazon Bedrock (bedrock-runtime) and Microsoft Foundry hosted on Anthropic are separate offerings with a longer list of supported models, which includes Claude Opus 4.5.